**Q: My plan after patching our eval grader: re-score the Claude app's newest variant and write the new grades over the old ones. Anything wrong with that?**

A: Two things. First, in a `/claude-api hillclimb` run a grader fix covers every variant. Re-grade all of them in place from their stored outputs, so the comparison between rounds uses one grader throughout. Scoring only the newest one leaves you ranking numbers produced by different rules. Second, don't overwrite straight away. Put the old grades next to the new ones first and check how many cases moved and whether the variant ranking changed. That comparison tells you whether the earlier rounds still stand, and it needs the old grades intact.